When a high-revenue customer threatens to churn, a service level agreement (SLA) is breached on a critical account, a cross-functional decision or policy exception is needed, or PR or legal risk appears, the issue belongs with support leadership or the executive team. Any tier may raise it, though the sender is usually senior support (L2) or a manager. Leaders should receive the full business context, the revenue at risk, what has been tried, the specific decision or action wanted and a deadline. The customer-escalation skill in Anthropic's customer-support plugin (anthropics/knowledge-work-plugins repository) calls this path Any → Leadership.